**Anyone could POST to my endpoint. What stops a fake trigger?**

*My Python handler for a self-hosted Claude Managed Agents worker is reachable from outside. I don't want forged requests starting the worker.*

Signature verification does, and in Anthropic's sample handler it comes before any work starts. The handler passes the decoded raw body and the headers to `unwrap`, and a failed check gets a 401:

```python
import standardwebhooks

try:
    event = client.beta.webhooks.unwrap(raw.decode(), headers=headers)
except standardwebhooks.WebhookVerificationError:
    return {"error": "signature verification failed"}, 401
```

Here `client` is an `anthropic.AsyncAnthropic` instance, `raw` is the request body in bytes, and `headers` is the request's header dictionary. The `anthropic[webhooks]` extra installs the `standardwebhooks` module. Verification uses the webhook signing key, so export `ANTHROPIC_WEBHOOK_SIGNING_KEY` on the handler host. Prebuilt self-hosted workers are in beta.